You signed in with `ant auth login`, yet Claude Code or a Claude Agent SDK program doesn't seem to follow the profile choice that the Anthropic CLI (`ant`) makes. Normally both honor the CLI's profile resolution. They depart from it when a separate directory is configured and has its own profile, recognizable by a name made of `claude-code-` plus eight characters. The variable that points to such a directory is `CLAUDE_CONFIG_DIR`, and setting it matters here only if that profile exists.